One headline workstream in the MCP Apps Working Group charter, initial version 2026-05-21, has the status Maintained rather than In Progress or Draft. Ido Salomon (@idosal) champions it, and it spans accessibility, discovery coordination, documentation, examples, authoring tools and the reference host for the Model Context Protocol (MCP) extension for interactive user interfaces. Its name is developer experience and ecosystem adoption.